**Target directory and deadline for downloaded inputs**

*Terse one. Claude Managed Agents, self-hosted sandbox, SDK worker built with `workdir="/workspace"`. Where do session files go, and by when?*

They go in the working directory, and staging should be complete before any tool runs. With the Python worker constructed this way, the working directory is `/workspace`:

```python
worker = EnvironmentWorker(client, workdir="/workspace")
```

Your own launch code, meaning the spawn script or `--on-work` handler, does the staging. It first reads the file references from the session's `metadata` by calling `GET /v1/sessions/{session_id}`, then places the files there. Anthropic doesn't mount files or GitHub repositories into self-hosted sandboxes, so nothing else will supply them. Managed Agents is in beta on the Claude API and Claude Platform on AWS.